**Questions and answers: platform labels in the Zoom React Native wrapper's init config**

*Where is the init config documented?*
It appears in the Wrapper API Reference for the Zoom Meeting SDK React Native package. That file belongs to the Zoom plugin, a partner-built Claude plugin kept in Anthropic's knowledge-work-plugins repository on GitHub. Besides the init config, which is the argument to `initSDK(config)`, the file lists the wrapper's methods and highlights of its join and start configs.

*Is any init field required?*
No. The reference marks each of the seven fields as optional.

*Which fields have no platform attached?*
Three have none. `jwtToken` and `domain` are strings, and `enableLog` is a boolean.

*Which field is for Android?*
Only `logSize` is, and it is also the sole field of type number.

*Which fields are for iOS?*
`bundleResPath`, `appGroupId` and `replaykitBundleIdentifier` are, and each takes a string.

*Do the two fields with "log" in their names share a label?*
They do not. `enableLog` is listed without a platform, whereas `logSize` is tagged Android.

*How do the types add up?*
Five fields are strings: the two unlabeled ones, `jwtToken` and `domain`, plus the three for iOS. One field, `enableLog`, is a boolean, and one, `logSize`, is a number. Counted by label, three fields are unmarked, one is Android and three are iOS.